The Microsoft Dataverse plugin is a plugin for coding agents, listed in the Claude plugin marketplace on claude.com. Its scope spans eight areas of Dataverse work: record CRUD (creating, reading, updating and deleting records), bulk data operations, advanced queries, schema and metadata, administration, security, environment management, and solution lifecycle. The plugin handles these areas through three kinds of workflow: MCP (Model Context Protocol), CLI (command-line interface), and SDK (software development kit).